**The `source` parameter of List Skills**

`source` is an optional string query parameter of List Skills (`GET /v1/skills`), a beta endpoint of the Claude API. When it is provided, only skills from the specified origin are returned. The value `"custom"` limits the results to user-created skills, and the value `"anthropic"` limits them to Anthropic-created skills. To see only the skills that Anthropic made:

```bash
curl "https://api.anthropic.com/v1/skills?source=anthropic" \
    -H 'anthropic-version: 2026-10-21' \
    -H "Authorization: Bearer $ANTHROPIC_API_KEY"
```